Diagnosing a drop in sales is the kind of multi-step job that can span Google Merchant Center, Klaviyo, BigCommerce, WooCommerce, Amazon Seller Central and Shopify. For work of this kind across the six platforms, the Windsor.ai for E-commerce plugin in the Claude marketplace provides an e-commerce analyst, which its listing names `ecommerce-analyst`.